**How can I tell whether prompt caching is actually working in the commerce-agents reference agents?**

Read the usage counters. In Anthropic's anthropics/commerce-agents code, `turn_complete` carries `usage` and `elapsed_ms`. The `usage` value comes from `usage_totals` in `commerce_common/turn.py` and is the sum over the turn's model calls. For per-call detail, every call logs one line with the same counters and its own time through `log_model_call`, on `shopping_agent_runtime.orchestrator` for the shopping agent and `merchant_agent_runtime.orchestrator` for the merchant agent.

The commerce-prompt-caching skill gives a simple diagnostic: zero cache reads on the second turn of a conversation means the prefix changed between the requests.